**A `denyRead` entry that stops protecting a path**

A `sandbox.filesystem` entry, an `Edit` rule, or a `Read` deny rule shapes the Claude Code sandbox only if the settings source that holds it is not excluded. When that source is excluded, none of those three apply to the sandbox, so a path denied only there isn't blocked by that entry. Sources are excluded with `--setting-sources` in Claude Code or with the Agent SDK option `settingSources`.